SDK-based context compaction, set with `compaction_control` in the Claude Agent Python SDK, replaces conversation history with a summary once token usage passes a threshold. Short tasks do not need it. The Claude Cookbook tutorial of November 24, 2025 advises against compaction when a task completes within 50k-100k tokens, because it then adds unnecessary overhead. The advice concerns the SDK-based feature, which serves older models and setups with a cheaper summarization model; for Opus 4.6, server-side compaction is the recommended option.